**I've got several rules drafted for the Claude for Office add-in. How do they fit together, do I need one per feature, and where does the result go?**

They all go into one JSON array of statements, which is the `access_policies` value. You don't need a statement per feature, because `action` also accepts an array that applies one statement to several actions. This array holds a single statement that denies both file uploads and skill authoring, and since it has no `resource` it applies everywhere:

```json
[
  { "effect": "deny", "action": ["file.upload", "skills.authoring"] }
]
```

Hand the finished JSON to the manifest command of the claude-for-msft-365-install plugin, `/claude-for-msft-365-install:manifest`, as one more key. That command generates the customized add-in manifest XML.